Calling the API too frequently makes the Zoom Meeting SDK for Windows return 18, `SDKERR_TOO_FREQUENT_CALL`, and having another SDK instance in progress returns 14, `SDKERR_OTHER_SDK_INSTANCE_RUNNING`. Skipped setup steps have their own numbers in the Zoom plugin's error table: missing initialization before use is 7 (`SDKERR_UNINITIALIZE`) and missing authorization before use is 8 (`SDKERR_UNAUTHENTICATION`). A lack of permission gives 12, `SDKERR_NO_PERMISSION`. An unknown error is 13, `SDKERR_UNKNOWN`, and an internal SDK error is 15, `SDKERR_INTERNAL_ERROR`.